To receive a haiku from `claude-opus-5-6` as a stream of events in PHP, an application names the model, sets a token limit and supplies the conversation messages. With the Anthropic PHP SDK at v0.5.0 or later, these go in as the camelCase named parameters `model:`, `maxTokens:` and `messages:` (older releases throw `Unknown named parameter $model`). The method that accepts them is `createStream`, reached through `$client->messages`, where `$client` is the SDK client:

```php
$stream = $client->messages->createStream(model: 'claude-opus-5-6', maxTokens: 64000, messages: [['role' => 'user', 'content' => 'Write a haiku']]);
```